Before starting setup, check your rights in three places. On the billing account, you need to be allowed to buy in Google Cloud Marketplace. On the project, you need to be allowed to enable services. For the closing step, where you open the Claude Console, you need an IAM role that permits it; among the predefined roles, that means `roles/claude.admin` granted on the project. Together these are the access prerequisites for Claude Models on Google Cloud (Anthropic managed), the Claude API run by Anthropic.